Handling an `HTTP 401 Unauthorized` response is a required ability for Model Context Protocol (MCP) clients under the authorization rules of version 2026-07-28 of the specification. A client MUST be able to respond appropriately when the MCP server sends that status. Such a response may carry discovery information, including the `resource_metadata` URL that leads to the server's list of authorization servers, so the client MUST also be capable of parsing the header that holds it, `WWW-Authenticate`.